**`BetaManagedAgentsCredentialValidationStatus`**

`BetaManagedAgentsCredentialValidationStatus` is a type in the beta Claude API for Managed Agents vault credentials. It expresses the overall verdict of a credential validation probe, meaning the check run when a credential is validated. The type allows exactly three string values, which are `"valid"`, `"invalid"` and `"unknown"`.

```
BetaManagedAgentsCredentialValidationStatus = "valid" or "invalid" or "unknown"
```